**I keep seeing "structured outputs" mentioned around the Claude API. I'm fairly new to this, so what does it actually do?**

Structured outputs is a feature of the Claude Developer Platform that controls the shape of Claude's API responses. A developer specifies either a JSON schema, which describes the structure a piece of JSON data must have, or a set of tool definitions. According to Anthropic, the feature ensures that API responses always match those schemas or definitions. Anthropic introduced it on November 14, 2025, as a public beta for Claude Sonnet 4.5 and Claude Opus 4.1.